# Design note: keeping Claude Tag access predictable

This note sets conventions for admins who manage Claude's access in Slack with Claude Tag. Access is granted at three scopes: **Slack** (all connected workspaces and channels), a workspace, or a channel. Bundles and single items inherit downward through them.

**One host, one credential per scope.** Avoid binding overlapping credentials for a host at the same scope. Claude Tag gives admins no way to configure which comes first within a scope, which leaves both the admin and any security review unable to say which key acts.

**Pin a channel by removing wider credentials.** A channel-level credential doesn't shut out wider ones. If it is limited to certain paths or HTTP methods, requests it doesn't cover use a workspace or **Slack** credential that does cover them. A channel that must use a single credential for a host should have credentials for that host attached at its own scope and nowhere above it.

**Know where each change is made.** Cleanup starts from the **Claude's access** table on the scope's page, but only some rows can be removed there:

| Item | Where to change it |
| :- | :- |
| Plugin, skill, or domain marked **Added here** | The row's menu |
| Connector (no row menu) | Select the row, then edit **Assign access** on the connector's page |
| Repository (no row menu) | GitHub access configuration |

**Treat the fetch tool separately.** Domain blocks are enforced by Agent Proxy on the requests it receives. In an Anthropic-hosted environment, a block doesn't apply to pages Claude opens with its built-in fetch tool. The environment's network access setting decides those, so review it alongside any block.